**Any Claude plugin for Informatica?**

Yes. The Plugins page of the Claude marketplace, at claude.com/marketplace/plugins, includes one whose listing reads: "Governed catalog discovery for Informatica Intelligent Data Management Cloud." The Informatica product it targets is Intelligent Data Management Cloud, and the function it advertises is catalog discovery, which the listing qualifies as governed. It is one of the 2453 plugins on that page, which presents plugins in general as a way to bring the tools you already use into every Claude conversation.